**Same tools, same names, every request. So why does the Claude API report `tool_schema_changed`?**

The names match, but the text behind them doesn't. `tool_schema_changed` (kind `tools_changed`) is a preserved-thinking prefix break, meaning something ahead of a replayed `thinking` block was edited. Here the edit is in a tool's description or schema. Typical culprits are a date, a refreshed token, a live listing, or a version string embedded in the description.

Running `prefix_diff.py` gives a line like `tools: X description changed at char N`, which identifies the tool and position. Check for descriptions or schemas built from templates or application state. Then freeze each tool's text for the life of the conversation: store the definitions as you first sent them and replay those stored copies.